**Edit key policy** is the step of the AWS KMS console wizard (**Customer managed keys** > **Create key**) where access is set for a key used with customer-managed encryption keys (CMEK) on Claude Platform on AWS. Click **Edit** and replace the whole policy with the key policy you wrote beforehand. In the two steps before it, select no key administrators, select no key users, and add nothing under **Other AWS accounts**. Your own policy already gives your AWS account full admin control and grants the access that is needed.